# How to get text and images out of a PDF

These steps follow the pdf skill that Anthropic publishes in its anthropics/skills repository on GitHub.

**1. Pull the text from the command line.** The pdftotext program, part of poppler-utils, takes a PDF and an output file name.

```bash
pdftotext input.pdf output.txt
```

**2. Adjust the extraction if needed.** Add `-layout` when the layout should be preserved. To read only part of the document, give a first and last page; the second command below covers pages 1-5.

```bash
pdftotext -layout input.pdf output.txt
pdftotext -f 1 -l 5 input.pdf output.txt
```

**3. Switch to OCR for a scanned PDF.** OCR stands for optical character recognition. The method needs two Python packages, installed with `pip install pytesseract pdf2image`. Order matters here: pdf2image turns the PDF into images first, and pytesseract then reads each image. The loop labels every page's text with its page number.

```python
import pytesseract
from pdf2image import convert_from_path

images = convert_from_path('scanned.pdf')

text = ""
for i, image in enumerate(images):
    text += f"Page {i+1}:\n"
    text += pytesseract.image_to_string(image)
    text += "\n\n"

print(text)
```

**4. Save the pictures separately.** A second poppler-utils program, pdfimages, extracts all of a document's images. The last argument is a prefix for the file names.

```bash
pdfimages -j input.pdf output_prefix
```

The results are named `output_prefix-000.jpg`, `output_prefix-001.jpg` and so on.